**Our pen tester got code running in a page through `navigate` alone. How?** *We never enabled `javascript_exec`, so I expected script execution to be impossible.*

The likely route was a `javascript:` URL. In the beta browser toolset of the Anthropic Python and TypeScript SDKs, such a URL handed to `navigate` executes as script inside whatever page is currently open. The state of `javascript_exec` makes no difference, and egress rules on the container can't stop it either.

The SDK performs no check on URL schemes. That job belongs to your driver, the class you supply to operate the browser. Have it refuse `javascript:` and every other scheme you don't intend to open. For most drivers, accepting only `http` and `https` is enough.